**Which lead-in line for Claude Opus 5.6 after tool results?**

*Two kinds of text arrive while my agent works: approval decisions my app passes along, and chat from the user. Can I paste either one raw into a system message?*

Not on Claude Opus 5.6. When you place a mid-conversation system message (a `role: "system"` entry in the Messages API `messages` array) after tool results, begin with a line that introduces the text. Without it, Claude Opus 5.6 might ignore content like a decision or a handoff note. Choose the line by origin. Text from your application opens with "This app received the following while you were working." The user's own words open with "The user sent the following message while you were working."

```json
{
  "role": "system",
  "content": "This app received the following while you were working. The refactor plan was approved."
}
```